While reviewing a design note for a ski resort's lift status assistant, an engineer finds a line that a teammate wrote from memory: letting Claude reason between lookups rules out zero data retention. She wants to correct or confirm it before the note is shared.

The line is wrong as written. Reasoning between tool calls is interleaved thinking, in which Claude can think about a tool's result before its next call or its answer, and the feature is eligible for zero data retention (ZDR). The eligibility carries a condition: restrictions apply to Covered Models, a category of models that Claude Platform names in its ZDR note for this feature. An accurate replacement states both halves, that interleaved thinking is ZDR eligible and that Covered Models are restricted. The engineer should also check whether the model chosen for the assistant is a Covered Model.